Subscribers to a chess-tutoring site can upgrade in the middle of a lesson, which moves them from `claude-haiku-5-5` to `claude-opus-5-6` with a longer coaching prompt. The developer wants the lesson so far to carry over.

Lessons run on message threads, the Claude API beta (header `message-threads-2026-08-12`) that keeps a conversation on the server. An existing thread can't absorb either change. `model` is a fixed field, like `tool_choice`, and a different value returns a 400 error with the code `thread_fingerprint_mismatch`. `system` is create-only, like `tools`, and sending it on a continue request returns a 400 error.

The upgrade needs a new thread. The site sends its saved copy of the full conversation with the new `model` and `system` and `"thread": {"type": "create"}`, then continues from that response's `id`. On a model with preserved thinking, a changed `system` or `tools` also means leaving out earlier `thinking` and `redacted_thinking` blocks.